**Why does my filter for `rescheduling` sessions return nothing on a self-hosted server?**

*Our monitoring counts retries by listing sessions in `rescheduling`. Since moving to self-hosted Claude Managed Agents the count is always zero. Have retries stopped?*

A zero from that filter tells you nothing about retries. On a self-hosted Claude Managed Agents server, sessions stay `running` while they retry, and the `rescheduling` status never appears.

Watch the session's events instead. A retry shows up as a `session.error` event whose `retry_status` field has the type `retrying`. The field name varies by SDK language: it is `retryStatus` in Java and PHP, and `RetryStatus` in C# and Go. Base your retry count on those events.